Kofi administers the network at a manufacturing firm. The firm's OAuth 2.0 server lives on the office network, where colleagues reach it by an internal name or a bare IP address. He wants Claude in Slack to get access tokens from it for the parts-catalog API.

A Claude Tag authorization server connection does that exchange, but the token endpoint (the URL where Claude trades its identity token for an access token) has to be reachable from the internet over HTTPS at an address with a domain name. An example is `https://auth.example.com/oauth2/token`.

The console doesn't accept an address that is:

- an IP address
- a private-network name
- an Anthropic-owned host
- a cloud token-exchange host

Kofi therefore needs to publish the endpoint under a public domain name with HTTPS before it is entered in the **Token endpoint** field on the **Federated agent access** page.